The `oncall-handoff` report template in Anthropic's claude-tag-oncall plugin calls for a mechanism flow diagram when an incident's explanation involves more than two systems. The diagram is simple, made of boxes and arrows, and shows what broke, what it hit, what the user saw, and what recovered it. Claude is told to post it as its own message with a one-line caption.